# Remote Control for iOS testing from Projects

Remote Control lets Claude work on your Mac instead of in the cloud, which is what makes it possible to test an iOS app from Projects in Claude Code Desktop. A project has Claude working in the cloud by default, while Apple's iOS Simulator runs on the Mac, so Claude needs this route to test the app there. The app then appears in the iOS Simulator pane, a public beta on macOS. This workflow requires Claude Desktop v19.28495.0 or later, and Team and Enterprise organizations must have Remote Control turned on.